**Q: I assumed the Saypage plugin for Claude only writes Instagram content and has nothing to do with earning money. True?**

No. The Saypage listing in the Claude marketplace describes two uses aimed at income. The first is turning a Reel's views into customers, which the listing breaks into three pieces: a web page, a keyword DM (a direct message sent to followers who comment a chosen word), and a review of each step. The second is getting paid by brands, using a media kit page that the listing says is "built from your real numbers." Writing Reels, captions and carousels is also part of the plugin, alongside these two uses.